The two environment types in Claude Managed Agents (beta) differ in what reaches Anthropic. A cloud environment, which Anthropic runs, sends or holds there the conversation history, tool results, the sandbox's files and state, skills, and memory stores. A self-hosted sandbox still shares the conversation history, tool results, skills, and memory stores with Anthropic. Its files and processes, however, stay on your worker, the program you run to carry out tool calls.